**The Next Token Prediction continuum**

The Next Token Prediction continuum is a way to locate tasks given to a generative AI model. At one end lies the well-worn path, meaning familiar patterns that the model has seen many times. At the other end lies novel territory. Claude Academy's AI Capabilities and Limitations course teaches learners to place their tasks along this range. Next Token Prediction itself refers to the model writing answers word by word based on what tends to follow what.